Teams that found and fixed the most vulnerabilities converged, by Anthropic's account, on a variation of existing best practices. They first settled what counts as a vulnerability in a threat model and built a sandbox that isolates agents and proves exploits. Models then searched the code, findings were independently checked for exploitability, duplicates were merged and ranked by severity, and fixes were applied, confirmed and followed by a search for variants. Anthropic distilled this into six steps (threat model, sandbox, discovery, verification, triage, patching) and called it the find-and-fix loop in its May 27, 2026 guide "Using LLMs to secure source code".